Before closing the books for spring 2027, the treasurer of a public aquarium asks a developer whether the Claude costs shown for each project might be reshuffled later. The developer had planned to freeze screenshots as proof.

The Claude usage and cost endpoints (beta, header `analytics-usage-cost-2026-08-24`) report by project with `group_by[]=claude_project_id`. How stable each row is depends on when the usage received its project. Usage that already belonged to a project at the moment it occurred never leaves that project. The only usage that can change rows is usage that had no project when it occurred and dates from before December 15, 2026 (UTC).

Spring 2027 falls after that cutoff, so its usage doesn't move between projects. For months before the cutoff, the developer should treat the originally unassigned part of the split as open to change.